**Running Claude Code in a container, I see "AWS default-chain credential resolve timed out". What typically makes the chain hang?**

Two causes are common, and one fits your setup. In a container or VM, the AWS credential chain probes the instance metadata service (IMDS), and if IMDS never answers, the chain stalls. The other is a `credential_process` command in your AWS profile that waits for input it has no way to receive.

In either case the chain produces nothing within Claude Code's 60-second limit, so the request fails locally, without reaching Amazon Bedrock, Claude Platform on AWS, or the Mantle endpoint. Running `aws sts get-caller-identity` in the same shell with the same `AWS_PROFILE` shows whether the hang also occurs outside Claude Code.